**Q: I believe the clinical-trial-protocol skill uses a two-sided test at alpha 0.05 for every trial design, non-inferiority included. Am I remembering that right?**

Not for non-inferiority. In Section 9.1 (Statistical Hypotheses), the clinical-trial-protocol skill from Anthropic's anthropics/healthcare repository says testing is typically two-sided at alpha 0.05 for superiority trials and one-sided at alpha 0.025 for non-inferiority trials. The protocol has to state which applies. It also states two hypotheses for the primary endpoint. The null hypothesis (H0) is typically that there is no difference between intervention and control on that endpoint. The alternative hypothesis (Ha or H1) is typically that there is a difference, for superiority, or that the intervention is non-inferior to control, for non-inferiority.